**Confirming that a skill's injected command gets blocked in Claude Code**

The following message in a Claude Code terminal session shows that a hook stopped a shell command during skill loading:

```
Not run in /hook-test: echo 'rm -rf' (blocked by hook: Destructive command blocked by hook)
```

To produce it on macOS or Linux, put only `` !`echo 'rm -rf'` `` in `.claude/skills/hook-test/SKILL.md`, open a terminal session and enter `/hook-test`. Nothing is deleted and no approval is asked for, since the command is read-only. The check assumes the `block-rm.sh` blocking script is registered on `PreSkillShellCommand`, which requires v2.1.332 or later.